A brewery group's operations engineer finds a bug in the newest version of its batch-tracking plugin and sends the call that rolls members back to the previous version. The response is a `500`, and she hesitates to press the button again in case a second attempt makes things worse.

She can resend it. In the Plugins API, which Claude Enterprise organizations use to manage their plugins, what may be repeated after a `500` (internal error), a `503`, or a lost response depends on the request. These are safe to repeat:

- Reading
- Validating a marketplace
- Changing the served version, meaning the version that members receive
- Setting an installation setting, which controls who can use a plugin
- Setting a marketplace default

Her rollback is a served-version change, `POST /v1/organizations/plugins/{plugin_id}`, so it qualifies. Uploads are not on the list, because a failed upload might have been stored.